**Finding the Asana tools for portfolios and status in Claude**

For portfolios in Asana, the Claude marketplace page on claude.com shows three tool names, and for status it shows one. The status entry is `get_status_overview`. A portfolio's items are named in `get_items_for_portfolio`, while the singular `get_portfolio` and the plural `get_portfolios` complete the portfolio group. These tools are part of the Asana connector, which opens Asana's Work Graph to Claude.